Install it during the session: that is the rule for a Go module whose host is not among Anthropic's well-known public ones, when a Claude Managed Agents (beta) environment uses `limited` networking. The agent first runs a command such as `go env -w GOPRIVATE=go.example.com` (with the host in `allowed_hosts`), or the `GONOSUMDB` equivalent for a cached version, and then fetches. Both skip `sum.golang.org` verification and suit trusted hosts only. Preinstallation happens before either setting can exist, which is why these modules stay out of the environment's `packages` field.